Deploy on AWS, a plugin in the Claude marketplace, guides a deployment through five stages in order. First it analyzes the codebase. Second, it recommends AWS services. Third, it estimates the monthly cost. Fourth, it generates Infrastructure as Code (CDK/CloudFormation), which describes the cloud resources in code. Fifth, it executes the deployment. All five stages take place without the user leaving the editor.